Scheduled tasks, multi-tab workflows and smarter navigation on everyday sites were among the updates Anthropic had released by November 24, 2025, the day it opened a beta to every Max plan subscriber. "Max" here covers what are now the Max and Ultra plans, as an editor's note specifies for mentions in the post dated before October 30, 2026. The beta followed three months of testing of the research preview of Claude in Chrome, Anthropic's browser extension.